**add_to_call_list and export_to_crm**

These two actions in the Common Room plugin's contact-actions skill send no messages. add_to_call_list places contacts on a dialer call list. export_to_crm creates or updates records in the CRM, with the warning that it overwrites fields on existing records. The export action has a second use as well: it adds people to Outreach as prospects without putting them in a sequence.